**Positive versus negative examples for concision on Claude Sonnet 5**

Positive examples show Claude Sonnet 5 how to communicate with the appropriate level of concision. Negative examples, and instructions that say what not to do, describe the unwanted behavior instead. When a prompt is extended to prevent a specific kind of verbosity such as over-explaining, the positive kind tends to be more effective. This is a tendency rather than a guarantee.